The Artifacts setting that an organization's admin controls gained a further effect in Claude Desktop v1.37937.0 (2026-08-25). In organizations where the admin had turned Artifacts off, the release removed members' ability to share chat artifacts. The removal did not reach backward: links that had been shared before kept working. It appeared in the General part of the release notes.